Haiku 5.5 has long-prompt rates, and a Claude apps gateway on Claude Code v2.1.334 or newer lets an operator set them for the spend meter. The operator opens the model's row under `pricing.overrides` in `gateway.yaml` and nests a further group of keys in it: the threshold `above_prompt_tokens: 100000` and five rates named `input`, `output`, `cache_read`, `cache_write_5m`, and `cache_write_1h`. That nested group is the `long_prompt` block.